**Q: Is there a ready-made listener in the email-agent demo (claude-agent-sdk-demos) that clears promotional mail out of my inbox? How does it decide what counts?**

Yes. The TypeScript example `auto-archive-newsletters.ts`, with id `auto_archive_newsletters`, listens for `event: "email_received"` and automatically archives newsletters and promotional emails. Its test is keyword matching on lowercased text:

```typescript
const from = email.from.toLowerCase();
const subject = email.subject.toLowerCase();

const isNewsletter =
  from.includes("newsletter") ||
  from.includes("noreply") ||
  from.includes("no-reply") ||
  subject.includes("unsubscribe");

if (!isNewsletter) return;
```

Any one match is enough: "newsletter", "noreply" or "no-reply" in the sender, or "unsubscribe" in the subject. When none of them matches, the handler returns early and leaves the email alone.